A marketing manager taught himself just enough programming to put up a personal website. The code is messy, and there are features he has wanted for a long time but cannot work out how to add.

Holly Li, product manager for Figma Make, described the same position in Anthropic's case study on Figma. She said: "I spent 30 hours teaching myself React to build my website. With Claude, I refactored and improved all that code in a single day, adding features I'd always wanted but couldn't implement myself." Refactoring means reorganizing existing code to improve it. Her account covers one person's project: 30 hours of self-taught work to build the site, then one day with Claude to rework it and extend it. The case study gives it as her firsthand experience with the model that powers Figma Make.